**Q: My Claude Code plugin's settings file has a line like `field2: "value with spaces"`. I assume that grepping the line and cutting off the key gives me the clean value, quotes gone. Correct?**

A: No. Cutting off the key leaves the double quotes in place, and a second `sed` step removes them. The parsing reference in the plugin-dev toolkit's plugin-settings skill shows both forms for `.claude/plugin-name.local.md` files. `$FRONTMATTER` holds the YAML extracted from between the file's `---` markers.

```bash
# Simple value
VALUE=$(echo "$FRONTMATTER" | grep '^field_name:' | sed 's/field_name: *//')

# Quoted value (removes surrounding quotes)
VALUE=$(echo "$FRONTMATTER" | grep '^field_name:' | sed 's/field_name: *//' | sed 's/^"\(.*\)"$/\1/')
```

`grep` selects the line that starts with the field name, and the first `sed` drops the key and the spaces after it. The appended `sed 's/^"\(.*\)"$/\1/'` strips the surrounding double quotes.